**Q: Verifier agent can't tell whether a finding is right. What verdict does it give?**

Refuted. In the Claude API orchestration mode example (Python), a second wave of verifier subagents checks what the first wave reported, and the verifiers are instructed to treat uncertainty as a reason to refute. They are also told not to take the result on trust: each one re-derives the claims on its own from the underlying material, using bash. The prompt opens like this:

```python
"Adversarially verify the subagent result below: try to REFUTE it. Re-derive the "
"claims yourself with bash rather than trusting the result, and look for evidence "
"that contradicts them. Default to refuted if uncertain. Call report_findings with "
"summary 'refuted: <why>' or 'confirmed: <why>', citing the file:line or command "
"output that decided it.\n\n"
```

A "refuted" verdict can therefore mean disproved or merely unconfirmed, so read the stated reason.